# Which Request Form to Use for Get Queue Statistics

Get Queue Statistics, a beta endpoint that reports on an environment's work queue, can be called on three platforms. Each URL ends in `/v1/environments/{environment_id}/work/stats`, where the string `environment_id` is the single path parameter. The host and the authentication change with the platform.

**If you call the Claude API directly,** use `api.anthropic.com` with your API key as a bearer token:

```bash
curl https://api.anthropic.com/v1/environments/$ENVIRONMENT_ID/work/stats \
    -H 'anthropic-version: 2026-10-21' \
    -H 'anthropic-beta: managed-agents-2026-04-01' \
    -H "Authorization: Bearer $ANTHROPIC_API_KEY"
```

**If you use Claude Platform on AWS,** call the regional host and sign the request with SigV4 using AWS credentials. The workspace travels in a header:

```bash
curl https://aws-external-anthropic.$AWS_REGION.api.aws/v1/environments/$ENVIRONMENT_ID/work/stats \
    -H 'anthropic-version: 2026-10-21' \
    -H 'anthropic-beta: managed-agents-2026-04-01' \
    --aws-sigv4 "aws:amz:$AWS_REGION:aws-external-anthropic" \
    --user "$AWS_ACCESS_KEY_ID:$AWS_SECRET_ACCESS_KEY" \
    -H "x-amz-security-token: $AWS_SESSION_TOKEN" \
    -H "anthropic-workspace-id: $ANTHROPIC_AWS_WORKSPACE_ID"
```

**If you use Google Cloud (Anthropic managed),** call `claude.googleapis.com` with an access token from gcloud. The project and the workspace are both part of the URL:

```bash
curl https://claude.googleapis.com/v1/projects/$ANTHROPIC_GOOGLE_CLOUD_PROJECT/locations/global/workspaces/$ANTHROPIC_GOOGLE_CLOUD_WORKSPACE_ID/invoke/v1/environments/$ENVIRONMENT_ID/work/stats \
    -H 'anthropic-version: 2026-10-21' \
    -H 'anthropic-beta: managed-agents-2026-04-01' \
    -H "Authorization: Bearer $(gcloud auth application-default print-access-token)"
```

All three commands share the same `anthropic-version` and `anthropic-beta` values. The endpoint lists three headers as optional: `anthropic-version`, `anthropic-beta` (which takes an array) and `anthropic-workspace-id`. Of the three commands, only the AWS one sends `anthropic-workspace-id`, because it names the workspace by header while the Google Cloud command names it in the path.